Keiko leads support for a furniture retailer and wants customers' exact complaints from the past quarter, plus a count of what is still waiting. For Zoho Desk, the review-reputation skill in Anthropic's Small Business plugin uses three calls. It starts with `getTickets`, setting `receivedInDays` to 30 or 90 to match the window and sorting by `recentThread`; her quarter calls for 90. Next it runs `getThreads` on tickets whose subject reads as a complaint, to get the customer's verbatim wording. Finally, `getTicketsMetrics` supplies the open, overdue and on-hold counts for the report header. One detail prevents a failed call: `getTickets` rejects an `include` parameter, so any extra fields are requested with `fields` instead.